Finished with some organization chores, the creator of a birdwatching trip-log agent turns back to editing the agent itself. Her earlier `ant auth login --profile admin --scope org:admin --base-url https://api.anthropic.com` made `admin` the active `ant` CLI profile, while Claude Managed Agents resources in the beta `anthropics/anthropic` Terraform provider need a credential acting in one workspace on the Claude API.

The way back depends on what `ant profile list` marked with `*` before that login. If it marked a workspace login, she reactivates it by name:

```bash
ant profile activate <profile>
```

If nothing was marked, or `admin` itself was, she runs the same command with another workspace login. Should she have no workspace login at all, she makes one:

```bash
ant auth login --profile default
```

At a terminal, an unaliased provider block uses the active profile, so this switch decides how her agent resources authenticate.